A skipped tool call in the Claude API still receives a `tool_result` block. When a developer chooses not to run one of Claude's `tool_use` requests, the result carries that call's `tool_use_id`, sets `"is_error": true`, and gives a brief explanation in `content`. The typical case is a batch run sequentially in which an earlier `write_file` call failed:

```json
{
  "type": "tool_result",
  "tool_use_id": "toolu_02",
  "is_error": true,
  "content": "Not executed: the preceding write_file call failed."
}
```